**Relaying outside text in an async tools application**

Relayed text is outside text that an application passes to Claude in a `user` message. With async tools on the Claude Messages API, such text can be mistaken for the result of a call that is still marked `status: "running"`. Two rules apply when the application relays it. The application's code should say where the text came from, and it shouldn't send the text as a `user` message on its own.